Output limits, streaming, and parallel tool calls carry over intact when OpenAI SDK code is redirected to Claude through Anthropic's OpenAI SDK compatibility layer. Full support covers `max_tokens` and `max_completion_tokens`, `stream` and `stream_options`, and `parallel_tool_calls`. Stop sequences passed in `stop` work as long as they are non-whitespace. One field does need a new value: an OpenAI model name must be replaced by a Claude model name in `model`.